**The pinned version as the review gate (Claude Managed Agents)**

A pinned version is the explicit agent version number that a caller passes to `sessions.create` in Claude Managed Agents. It is the place to put review for prompt changes, since `agents.update` has no approval workflow of its own. Production callers should always pin, and the pinned number should be under change control. Anyone can then create v2, v3 or v10, and those versions sit on the server with no traffic. A version goes live only when the config that tells production callers which number to pass is updated, and that update follows the team's normal review process.